**Q: What goes in the request body when creating an MCP tunnel through the Claude API? Can I label it?**

A label is the only thing the body takes. Create Tunnel (`POST /v1/tunnels`) has a single body parameter, `display_name`, which gives the tunnel a human-readable name. It is optional, accepts a string or null, and must be 1 to 255 characters long when you pass a string, so an empty string is too short.

```json
{
  "display_name": "Internal MCP servers"
}
```

The hostname is not something you supply, because Anthropic assigns it at creation. The endpoint is part of the research-preview Tunnels API and requires the `anthropic-beta: mcp-tunnels-2026-06-22` header.